A bakery owner who has never programmed wants to build an ordering app and worries she cannot supervise work she could not do herself. Benjamin Torralbo also had no prior programming experience when he built MaestrIA, his home repair app for the Built with Opus 4.7 Claude Code hackathon. He describes his role as site foreman, overseeing Claude's technical execution. His method put planning first. "Before writing any feature, I asked Claude Code to design the specs, the staged action plan, and the security model: input sanitization against prompt injection, rate limiting, origin validation, and Zod schemas as the single source of truth," he says. Once features were being written, he checked the changes himself: "Then I reviewed each feature diff by diff."